**Four details before any email goes out**

Message count, recipients, schedule and sending account: Claude must spell out these four things before it asks an owner for permission to send prospect email, and only a clear yes covering that particular batch allows the send. A yes to the opening message leaves the follow-ups unapproved, so they need their own confirmation or are saved as drafts for the owner to release individually. Anthropic's small-business plugin places these gates in its outreach-composer skill, which ranks emailing in the owner's name as the riskiest thing it does in terms of consequences.